The topic of a strategic brief is not written into the command file in Anthropic's claude-cookbooks chief of staff agent. A placeholder, `$ARGUMENTS`, stands in for it in the opening line of the prompt:

```markdown
Create a strategic brief on: $ARGUMENTS
```

Above that line sits a block of YAML frontmatter with a `name` field and a `description` field. Together the frontmatter and the Markdown prompt body make up the definition of the `strategic-brief` slash command in this Claude Agent SDK example.